After a long run of contributions, Ingrid has become a maintainer of a Model Context Protocol (MCP) project. She works with coding agents daily and wonders whether her new role lets her keep doing so, and whether she can now drop the note about AI from her pull requests.

The MCP AI Contribution Policy says yes to the first question and no to the second. Maintainers and trusted collaborators may use AI when contributing to MCP projects. The reason is that they have been vetted on two counts: they understand the project deeply, and they have the domain expertise to steer AI agents in the right direction. The disclosure policy still applies to them as it does to everyone else. Ingrid continues to state that she used AI and to what extent, except on trivial changes like spacing or typo fixes.